A ticket queue at an IT services firm holds a dozen open discrepancies for a client organization whose security results can no longer be fetched. The developer considers deleting them and dropping the client from the polling list.

The Claude Compliance API's daily Security posture check prescribes something reversible. When an organization that previously returned a 200 from the Security posture endpoint returns a 404 on several runs in a row, take three steps, whatever the cause. Resolve its placeholders (stand-ins for what the endpoint or the stored Activity Feed activities lack) and its unresolved mismatches, with no review. Keep calling the organization. If it returns a 200, reopen those placeholders and mismatches.

The developer therefore marks the records resolved but retains them, and leaves the organization on the list. The repeated 404 itself still goes to a person, once.